# Connector Request Blocks in the Claude Connectors API

The Connectors API is a beta part of the Claude API, and only Claude Enterprise organizations can use it. Claude Platform (Claude Console) organizations have no access to it, and neither do organizations with HIPAA readiness enabled.

One of its objects is the Connector Request Block, typed `BetaConnectorRequestBlock`. A directory connector is a connector that has a listing in the connector directory. A block applies to exactly one such connector, and it stops the members of the organization from asking for that connector.

A Connector Request Block carries no identifier of its own. It is addressed through the connector it covers, using `directory_connector.id`. That value is the string ID of the connector's directory listing, and it begins with the prefix `mcpd_`. Connector Requests and Connector Request Blocks both expose this same ID as `directory_connector.id`, so a value read from a Connector Request can be used directly to look up a block.

The lookup operation is called Get Connector Request Block:

```
GET /v1/organizations/connector_request_blocks/{directory_connector_id}
```

The path parameter `directory_connector_id` takes the `mcpd_` listing ID, and the call retrieves the organization's block for that single directory connector. An administrator who wants to know about three connectors through this endpoint supplies three listing IDs, one per call.